A recipe-publishing company moved its editorial agent's tool execution from Anthropic's containers onto its own servers. An editor asks whether she can still review and correct what the agent remembers. The developer assumes the memories are now just local files and starts planning a viewer and a history log.

Neither is needed. For a Claude Managed Agents session in a self-hosted environment, the memory store held by Anthropic is still the source of truth. The files in the sandbox are a working copy that the SDK worker, `EnvironmentWorker` (Python, TypeScript or Go), downloads and syncs. Memory versions and redaction behave as they do for cloud sessions, and the editor can keep viewing and editing memories in the Console.

The developer can also see when the agent consults or changes a memory. Those reads and writes show up in the session's event stream as ordinary tool events.